The GitKraken plugin for Claude works with five services: GitHub, GitLab, Azure DevOps, Bitbucket and Jira. The plugin, which appears in the Claude plugin marketplace, connects Claude to a user's commits, branches, pull requests and issues, and these five are the platforms its listing names as the ones it works with.